After a long afternoon of work with Claude Code, Priyanka, a graduate student, could not remember which tools had been used or when. She wants a plain text history she can scroll through next time. The audit logging example from the plugin-dev plugin (anthropics/claude-plugins-official), found in the advanced reference of its hook-development skill, produces one. It is a hook, a script that runs on a Claude Code event:

```bash
#!/bin/bash
input=$(cat)
tool_name=$(echo "$input" | jq -r '.tool_name')
timestamp=$(date -Iseconds)

# Append to audit log
echo "$timestamp | $USER | $tool_name | $input" >> ~/.claude/audit.log

exit 0
```

Each run appends an entry to `~/.claude/audit.log` with four fields separated by pipes: a timestamp from `date -Iseconds`, the value of `$USER`, the tool name, and the full hook input. Since `>>` appends, earlier entries stay in the file. The script finishes with `exit 0`.